A high-school debate coach hesitates over the **API credits** section on claude.ai. He relies on Claude every evening to review arguments and on Claude Code to maintain a practice-round timer app. He would like to add AI-written rebuttal drills to the app through the Claude API, but fears that accepting the credits will shrink his everyday allowance.

It won't. The API credits included with a Claude Max, Ultra, or Team plan don't change the subscriber's usage limits in Claude or in Claude Code. The limits go neither down nor up when he claims.

The credits sit in the linked Claude Console organization and pay for the Claude API, Claude Managed Agents, the Claude Agent SDK, and the playground. He can link his Max plan and run the drills on the $100 USD monthly credit. Claude Code and extra usage in the Claude apps remain outside what the credits cover.